Before quoting a client, a freelancer needs to price a podcast tool in which Claude opens show-notes files and fixes guest names and timestamps. He has added a spreadsheet column for "cost per file edit" and cannot find a number to put in it.

The spreadsheet should be built on tokens instead. The text editor tool, which gives Claude commands to view and modify text files through the Messages API, uses the same pricing structure as Claude's other tools. Input and output tokens are billed at the standard rates of whichever Claude model handles the request, so the choice of model sets the rate.

One addition belongs in the input column. Version `text_editor_20250728` needs extra input tokens beyond the base: 974 on Claude 4.7 and later models and Claude Mythos Preview, or 745 on Claude 4.6 and earlier models.